Mariana is building a desktop front end for a coding agent and has hard-coded the lists of models, slash commands and output styles in her dropdowns. She wants the session to supply them instead.

The TypeScript Agent SDK (`@anthropic-ai/claude-agent-sdk`) does this through `initializationResult()`, which returns session initialization data typed as `SDKControlInitializeResponse`. Six fields are required: `commands` (`SlashCommand[]`), `agents` (`AgentInfo[]`), `output_style`, `available_output_styles`, `models` (`ModelInfo[]`) and `account` (`AccountInfo`). Five are optional: `fast_mode_state`, `fast_mode_disabled_reason`, `hooks_applied`, `sdk_mcp_manifests_parked` and `claude_code_version`.

```typescript
import { query } from "@anthropic-ai/claude-agent-sdk";

const q = query({ prompt: "Hello", options: {} });
const init = await q.initializationResult();
console.log(init.models, init.commands, init.available_output_styles);
```

Mariana fills her menus from the required fields and checks the optional ones for `undefined` before using them.